An agricultural sensor maker plans a script that gives Claude access to each new firmware repository on GitHub as soon as it is created. The company's Claude Enterprise organization keeps its data outside the US, and that detail decides whether the plan works.

The script would use the Claude Tag API (beta, Claude Enterprise only) to update a Claude Tag Bundle, which grants Claude repository access wherever the Bundle is attached in Slack. Organizations with restricted changes can't add repositories to a Bundle, and organizations that store data outside the US are among them. The script's central step is therefore unavailable to this company.

The limit also reaches one kind of removal. Dropping a single repository that an `owner/*` entry such as `acme-labs/*` covers means replacing that entry with the repositories to keep. That replacement counts as adding them, so an organization with restricted changes can't do it either.